**Will twenty playbooks crowd out the conversation?**

Mei leads a data engineering group and wants Claude Code to have twenty long playbooks available, covering migrations, backfills and incident steps. She hesitates because she assumes all that text would be sent with each message.

Skills, the markdown files of instructions and workflows that Claude Code can use, load in two stages by default. For model-invocable skills, meaning those Claude can load on its own, names and descriptions load at session start and Claude sees them in every request. The full content enters the conversation only when someone invokes the skill with `/<name>` or Claude loads it automatically.

Mei's twenty playbooks therefore contribute twenty names and descriptions to each request. The backfill playbook's body appears only once it is used, so a skill's context cost is low until then.